Pulling full extractions across many past client meetings takes longer, so the advisor is asked before that latency is spent. Unless the advisor agrees to the deeper pass, Claude's instruction is to stop at summaries of the last 1-2 meetings held in the meeting-intelligence tool (Zocks, for example). Anthropic's Claude for Financial Advisors plugin sets this in its `/pre-meeting` skill, which builds client review prep documents, under the heading "Default to summary-first."